### Build reported as green while it was still running

"Using `claude-opus-5-6` with async tools on the Messages API. My `build` call was still marked `status: "running"`, yet the reply said it passed. A teammate had pasted yesterday's log into the chat. I only ever send results in `tool_result` blocks. Is there an API setting for this?"

While an async call is running, Claude sometimes takes other text for that call's result. One route is outside text in a `user` message, such as a pasted log or a relayed message, and it happens even when you send results only in `tool_result` blocks. The other route is text in another tool's output, which the API can't prevent. Plan for both: don't let Claude's reading of such text gate a risky step.